**Am I right that the Eval-Driven Agent Development workshop turns decks into images on my own machine, and has separate code for inspecting the file's structure?**

Yes on both counts. In this Anthropic workshop, a generated deck is rendered to one JPG per slide with a command like this one for the `technology` task:

```bash
npm run render -- technology
```

The conversion from pptx to JPGs is the job of `src/render.ts`, which works through local Docker. During setup you build a render image, `cwc-pptx-render`, holding LibreOffice in a container. A different file, `src/parse-pptx.ts`, takes the pptx and extracts structural metrics from it.